**Can I search the Compliance API Activity Feed for a phrase someone typed to Claude?**

*I grepped a month of exported events for a product name our team discusses daily and got zero hits.*

That search will always come up empty. The Activity Feed is a log of who did what and when: authentication, chat creation, file uploads, project changes, administrative actions, and similar resource events. Neither the prompt text nor Claude's responses are captured in it.

The words themselves come from the Compliance API's chat, message, and file endpoints, which return message bodies and file contents. Call them with a Compliance Access Key (the key type created in claude.ai) that carries the `read:compliance_user_data` scope. Those endpoints serve Claude Enterprise content only.